Claude supports campaign planning at Anthropic by generating multiple creative variations quickly, according to the company. Marketing teams use those variations to test different messaging approaches and identify what resonates with target audiences. This testing happens before the teams commit resources to production.